A learner beginning Claude Academy's "AI Fluency for Creative Work" writes a single paragraph, left unpolished, about how they relate to AI in their creative work. Curious, hostile, already using it, avoiding it and conflicted are sample answers, and whatever is true qualifies. Next, they pick the most resonant of five concerns (dependence, authenticity anxiety, slop fatigue and guilt by association, settling for good enough, and "What I do is worthless") and name the fear or experience behind it. Last, they finish the sentence "By the end of this course, I want to be able to..." These notes form the "Starting Position Snapshot."